Intermediate breakpoints are extra `cache_control` markers placed inside a long turn in Claude prompt caching. Each breakpoint looks back at most 20 positions for a prior cache entry, so a turn that adds more than 20 positions, such as a long sequential tool loop or many text and image blocks, can make the next request miss. Placing an intermediate breakpoint about every 15 positions fixes this. An alternative is to put the marker on a block within 20 positions of the previous turn's last cached block.